Short, precise quotations under an answer depend on how the retrieved text was cut before it was sent to the Claude Messages API. A citation from `claude-opus-5-6` always spans complete text blocks, so a page sent as one piece comes back whole in `cited_text`, even when a single line was relevant. Sending the same page as several focused pieces lets the citation cover just that line's block. The place to make those cuts is the `content` array of the `search_result` block.